**We use Claude through Claude Platform on AWS. How do I list skills there with my AWS credentials?**

Sign the request with AWS SigV4 (AWS request signing) and name your workspace in a header. The path is `/v1/skills`, the beta List Skills endpoint, on a regional host:

```bash
curl https://aws-external-anthropic.$AWS_REGION.api.aws/v1/skills \
    -H 'anthropic-version: 2026-10-21' \
    --aws-sigv4 "aws:amz:$AWS_REGION:aws-external-anthropic" \
    --user "$AWS_ACCESS_KEY_ID:$AWS_SECRET_ACCESS_KEY" \
    -H "x-amz-security-token: $AWS_SESSION_TOKEN" \
    -H "anthropic-workspace-id: $ANTHROPIC_AWS_WORKSPACE_ID"
```

`AWS_REGION` appears in both the hostname and the `--aws-sigv4` value. The access key ID and secret go to `--user`, the session token goes in `x-amz-security-token`, and the workspace ID goes in `anthropic-workspace-id`.